**Working with files from a Claude Code mod**

A Claude Code mod that needs to read a file, save text, check whether a path exists, inspect it, or list a directory does so through the mods API that its hooks receive as `$`. Those five jobs map to `read(path)`, `write(path, text)`, `exists(path)`, `stat(path)`, and `list(path)`, all in the `$.fs` namespace. Where a path such as `package.json` points depends on the event: relative paths start from the working directory of the session, or of the subagent whose event the hook is handling. That holds for both `$.fs` and `$.process`.

```javascript
// Inside a hook
await $.fs.exists('package.json')
```